A pharmacy-inventory agent on Claude Mythos 5.2 is getting new telemetry, and its developer asks which fields would let someone later explain why a long session lost its earlier reasoning.

The cause to catch is a preserved-thinking break: an edit to the `system` prompt, `tools` or earlier messages invalidates the `thinking` blocks after it. For each Messages API request, in tests and in production, the log should hold:

- the conversation id and turn index
- the number of thinking blocks replayed
- every `input_transformations` entry (the response array listing dropped or mismatched blocks)
- the `anthropic-thinking-prefix-mismatch` header, if present (it is unpublished and may change or stop without notice)
- the HTTP status and, on a 400, the error text
- the request id
- a client-side digest of the bound parts: `system`, `tools` and `messages` up to each replayed block

`drop_block_probe.py` records all of these during a replay.